"Do we have to drop the live database to put the backup in its place?" asks a developer whose agents draft plant-care replies for a garden center. The team is rolling back self-hosted Claude Managed Agents and has loaded its backup into a second database, `<database>_restored`.

Nothing gets dropped at this point. The swap consists of two renames. First the current database becomes `<database>_upgraded`, and it stays on disk under that name. Then `<database>_restored` takes over the freed name `<database>`:

```sql
ALTER DATABASE <database> RENAME TO <database>_upgraded;
ALTER DATABASE <database>_restored RENAME TO <database>;
```

Because the restored data now answers to the original name, existing connection settings keep working. The current database remains until someone deletes it, so the disk needs room for both. On Kubernetes, stop the dispatcher, sandbox pods and servers before renaming.